A physics-lab notebook app needs Claude to fit curves to student measurements, plot them, and solve the underlying equations symbolically. The developer asks whether he must ship numerical libraries along with each request.

He doesn't need to. The Claude API's code execution tool (type `code_execution_20260120`) runs Python 3.11 in a sandboxed container on Anthropic's infrastructure, with these libraries pre-installed:

- Data science: pandas, numpy, scipy, scikit-learn and statsmodels
- Visualization: matplotlib and seaborn
- Math: sympy and mpmath

The notebook's tasks map onto that list. Measurements can be loaded with pandas, fitted with scipy or statsmodels, plotted with matplotlib or seaborn, and the equations handled with sympy. Checking the list early matters, because the container has no internet access and no other packages can be installed at runtime.